To keep intermediaries from reading tool calls, a developer at a board game publisher began sketching a wrapper that would encrypt each request body before it traveled between Claude and the private playtest database.

MCP tunnels on Claude Platform already include a layer for this. The feature, a research preview on the Claude API, connects a workspace to private Model Context Protocol (MCP) servers, and it uses inner TLS: an encrypted session that starts at Anthropic's back end and ends at the proxy in the publisher's network. The proxy terminates it using a certificate held by the publisher alone. As a result, neither Cloudflare, which runs the transport, nor any other network intermediary can inspect request or response payloads.

Connection metadata, such as timing and byte volume, does reach Cloudflare. The publisher's job is to secure the TLS private keys and renew the server certificate before expiry.